**Who validates `fileSha256`**

`fileSha256`, the SHA-256 hash that an MCPB package must list in its `server.json` entry, is not validated by the MCP Registry itself. MCP clients do check it before installation, to ensure that the file is intact. Downstream registries may add validation of their own. MCPB packages are artifacts hosted on GitHub or GitLab releases and declared with `"registryType": "mcpb"`, and the MCP Registry is currently in preview.